Before a release, the reviewer of a veterinary clinic's scheduling assistant reads through its Claude API tool list and finds several options stacked on single tools. Her question is whether stacking is allowed.

Optional tool definition properties can be combined on one tool, apart from two pairs. First, a tool with `defer_loading: true`, which stays out of the initial system prompt until tool search loads it, can't also carry `cache_control`, the prompt-cache breakpoint. The clinic's rarely used vaccine-record tool is deferred, so its breakpoint has to move to a non-deferred tool.

Second, a user-defined tool with `strict: true`, which makes names and inputs follow the definition, can't list a code execution caller such as `"code_execution_20260120"` in `allowed_callers`. For the custom booking tool, the team must choose between strict tool use and calls from sandboxed code. Each property also has to be available for that tool type.